The self-hosted Agent Proxy (public beta), which you run in your network for Claude Code self-hosted environments, refuses a session's request unless something allows the host. A host can be allowed by a Claude Tag bundle, meaning a named set of access such as connectors and allowed domains, or by a directly added connector or domain. Anthropic hosts that are allowed by default are the exception. HTTPS git clones fall under the same refusal unless they use Anthropic-managed git.